**The `b"%PDF-"` header check for output of Claude's `pdf` skill**

`b"%PDF-"` is the 5-byte header that the October 2025 Claude Cookbook Skills notebook uses as a basic validity test for PDFs generated by Anthropic's `pdf` skill (Claude API, Skills beta). The Python code opens the downloaded file in binary mode, reads the first 5 bytes and compares them with that value. The variable `file_path` is the location of the downloaded file.

```python
with open(file_path, "rb") as f:
    header = f.read(5)
    if header == b"%PDF-":
        print(f"PDF file is valid: {file_path}")
    else:
        print(f"File may not be a valid PDF: {file_path}")
```